Merchant agent changes in Anthropic's "A guide to the anatomy of effective commerce agents" (September 2, 2026) are checked the same way as capped consumer purchases: on the state that would result from the change rather than on the request alone. The checks cover caps on price movement, discount depth, restock size, and campaign budget. Alongside those caps is a list of protected fields that no change may touch.